**Requests that call for testing-strategy**

A user who writes "how should we test" or "what tests do we need" is using wording that Anthropic's Engineering plugin treats as a trigger. The phrases "test strategy for", "write tests for" and "test plan" serve the same role. Apart from those five phrases, the trigger also covers any case where the user needs help with testing approaches, coverage or test architecture. All of these lead to the plugin's testing-strategy skill, which designs test strategies and test plans.